**Using `/status` to look for a plugin-only hook lock in Claude Code**

Typing `/status` in a Claude Code session shows a `Setting sources` line, which helps when a skill's frontmatter hooks aren't registering. Look for `Enterprise managed settings` on that line. Its presence means a plugin-only lock is possible: an administrator can restrict hooks to plugins and managed settings, and a skill outside the exempt kinds then loses its frontmatter hooks. The next step is to ask your administrator whether the `strictPluginOnlyCustomization` managed setting locks hooks.